**Q: If I must shorten the messages array myself on a Claude model with the preserved-thinking check, do I lose the model's reasoning?**

Two client-side methods stay valid under the check, which compares the conversation as sent. The first is a client-side compaction that replays nothing earlier: replace the history with one summary message and continue from it. The second is to prune what you want and then drop every thinking block that comes after the pruned point. That second method costs you the reasoning those blocks held.

What fails is pruning an earlier turn while keeping the later thinking blocks, since the rewrite invalidates all of them. Server-side context editing and compaction avoid the problem because they do not count as edits.